**What goes in the URL when I delete an external key through the Claude API? Is there a length limit?**

The Delete External Key endpoint has exactly one path parameter, `external_key_id`. It is a string containing the ID of the External Key you want to remove, and its maximum length is 2048. You substitute it into the path:

```
DELETE /v1/organizations/external_keys/{external_key_id}
```

With an ID such as `ekey_01AbCdEfGhIjKlMnOpQrStUv`, the path becomes `/v1/organizations/external_keys/ekey_01AbCdEfGhIjKlMnOpQrStUv`. If you validate input before calling the API, 2048 is the upper bound to check against. Keep in mind that the request is rejected while any workspace still references the config.